Before a planned redesign, a telecom analyst named Priya wants a saved copy of every call path her utility company has built in Zoom Contact Center, plus a map of where callers enter each one. Her script should look and export, with nothing edited.

One classic OAuth scope, meaning one named permission that an app requests, fits that job: `contact_center_flow:read:admin`, described as "View all contact center flow information". The Zoom plugin's classic scopes reference in anthropics/knowledge-work-plugins associates seven APIs with it: List flows, Get a flow, Export a flow, List entry points, List flow's entry points, List the closures' flows and List the business hours' flows. Priya can use List flows to find them all and Export a flow for the copies. Importing, editing, publishing and deleting flows belong to a separate scope, `contact_center_flow:write:admin`.